Claude Code users who want to understand their token spending need answers to two separate questions: what sets the price of each token, and what sets how many tokens get sent. A small number of habits and settings then make the difference between a wasteful session and an efficient one. Anthropic walks through these points in an on-demand session featuring Lydia Hallie, titled "Maximizing Value from Claude Code".